**Q: We're porting an agent from the TypeScript Agent SDK to Python. I was told deferring a tool call from a PreToolUse hook is TypeScript-only. Still true?**

No, that changed in version 0.1.74 of the Claude Agent SDK for Python, which brought parity with the TypeScript SDK's deferred tool use round trip. The release added two pieces.

On the hook side, `PreToolUseHookSpecificOutput.permissionDecision` gained support for the `"defer"` decision, so a PreToolUse hook can set that value. On the result side, a new `DeferredToolUse` dataclass became available on `ResultMessage.deferred_tool_use`, which is where your application looks for the deferred tool use. Make sure your Python project runs 0.1.74 or later before porting that logic.